**Connection** is the part of an MCP tunnel's page in the Claude Console that shows the tunnel's **Domain** and **Token** (MCP tunnels are a Claude Platform research preview). A domain looks like `abcd1234.tunnel.anthropic.com`, and the token appears after a click on the eye icon. The quickstart stores the domain as `TUNNEL_DOMAIN` and uses it in the proxy's server certificate and in the proxy's `tunnel_domain` setting. It stores the token as `TUNNEL_TOKEN`, which is handed to the `cloudflared` container.